A team about to summarize leases, contracts or other legal documents through the Claude API weighs two things when picking a model. Errors matter in this kind of summary, so the default should favor accuracy, and for that reason Anthropic says to begin with Claude Opus 5.6 (`claude-opus-5-6`). Expense is the second consideration. If long files or a big document count push spending too high, the suggested step is to test a smaller model, with Claude Haiku 5.5 as the example.